Intuit Mailchimp is a plugin listed in the Claude marketplace, where its short description reads "Create marketing campaigns." The plugin works from business goals that a user provides and produces a campaign from them. Its listing names 12 tools, among them campaign-planner, edit-campaign and save-to-mailchimp, and it offers an "Add to Claude" link.